The permission outcome shows up twice on a Claude Managed Agents tool-use event that the server evaluated under the `auto` policy, and the two copies never disagree. One is the plain string in the top-level `evaluated_permission`; the other is `evaluation.evaluated_permission.type`. Whenever `evaluation.type` is `auto`, they match, so a top-level `"deny"` comes with a nested `deny`:

```json
{
  "evaluated_permission": "deny",
  "evaluation": {
    "type": "auto",
    "evaluated_permission": { "type": "deny", "reason_code": "high_risk" }
  }
}
```